**Our script reads `user.email_address` for every chat in the Compliance API list, and it crashed on one where `user` was null. How can a chat have no user?**

The `user` field in the response of `GET /v1/compliance/apps/chats` describes the person who created the chat. Normally it is an object with two strings, `id` and `email_address`:

```json
"user": {
  "id": "user_xyz456",
  "email_address": "user@example.com"
}
```

It is null when two conditions hold together: the API key is restricted to one organization, and the chat's creator is no longer a member of that organization. The chat did have a creator, but the field doesn't show them. Have the script check for null before it reads `id` or `email_address`.